**The structure of a Claude Design canvas and how the keyboard follows it**

Claude Design is the artifact template for making designs, prototypes, and one-pagers by chatting with Claude. A design is a canvas of artboards. Every artboard holds layers, such as text, shapes, and images, and one layer can contain other layers. Keyboard navigation follows that nesting.

The widest level is the editor's areas: the top bar, the canvas, and the properties panel. F6 sends keyboard focus to the next area and Shift+F6 to the previous one. Cmd+F6 on Mac or Ctrl+F6 on Windows can replace F6, with or without Shift. When something is selected and the properties panel is closed, F6 also stops at the toolbar floating over the selection. End any text edit with Escape or Tab first, because F6 takes you out of the edit without ending it.

Artboards come next. Press Tab until you land on an artboard's title, whose name includes its position, such as artboard 1 of 7. Space on the title selects the artboard. Return (Enter on Windows) goes inside, to its layers.

Layers are the innermost level. Tab and Shift+Tab step between them, and Home and End jump to the first and last. Return enters a layer that holds other layers, but on a text layer it starts editing, which Escape or Tab finishes. Shift+Return climbs one level. Escape leaves the artboard while keeping it selected, and a second Escape clears the selection. As you move, the editor tells screen readers what is selected and where it sits, such as 1 of 5.